**Do file checks for Inference hooks see every upload?**

*A colleague told me our AI security server will now get a yes-or-no vote on each file that anyone uploads. Accurate?*

Not quite. File checks for Inference hooks cover some uploaded files, not all of them. For a file that is covered, your organization's AI security server can allow or deny it, and the decision comes before the file is stored.

The scope has other limits worth passing on to your colleague. The feature was announced on December 4, 2026 as a beta, it was for Claude Enterprise organizations, and it concerned files that members upload on claude.ai. Don't treat a stored file as proof that your server approved it.